**Handover letter to the next maintainer of our Claude-based ticket router**

Hello,

You are inheriting a service that uses tool use on the Claude API: Claude asks for a tool in a `tool_use` block, our code runs it, and we answer with a `tool_result` block. Three parts of the code look as though they could be tidied. Please read this before you change them.

First, the loop stores each assistant message whole and returns it exactly as received. If you ever see a 400 `invalid_request_error` containing `` `thinking` or `redacted_thinking` blocks in the latest assistant message cannot be modified `` after a tool call, something in our code has changed Claude's thinking blocks. Send the full assistant message back untouched, then append the `tool_result`.

Second, the ticket lookup returns ticket fields and nothing else. It once ended with a sentence of ours about which queue to assign, and Claude began asking users whether they really wanted that instruction followed. That symptom usually means a developer's own directions are arriving inside `tool_result` content. The cure was to restrict the result to data and to move our directions out of it.

Third, every handler parses its arguments before looking at them, even when a substring check would be shorter. Raw string matching on serialized tool input should never be done. Parse first, with `json.loads()` in our Python handlers and `JSON.parse()` in the JavaScript ones.

Good luck with it.